**Reviewing a colleague's speed report for our Claude API service, I see three rows that just say "not tried". Is that acceptable?**

Those rows are incomplete. In the options table of a measured latency search, where many changes to a Claude API workload are compared on an eval, "not tried" always carries its reason. The reasons are:

- doesn't apply here
- not available
- already in the baseline (the current setup)
- not asked for
- small expected gain
- above your cost limit
- out of budget
- needs an eval

Two of these need extra care. "Above your cost limit" includes the price. "Not available" should be confirmed on the lever's freshly fetched documentation page, never on a cached availability list alone, because a skip is the one decision that the eval never gets to correct.